# Questions and Answers on Zoom Phone Classic OAuth Scopes

These answers follow the classic OAuth scopes reference in the oauth skill of the Zoom plugin for Claude (partner-built/zoom-plugin in anthropics/knowledge-work-plugins), where each Zoom scope is shown with its description and associated APIs.

**How many call log scopes does the reference list?**
There are five: `phone_call_log:read`, `phone_call_log:read:admin`, `phone_call_log:write`, `phone_call_log:write:admin` and `phone_call_log:master`.

**Do the two call log write scopes have different APIs?**
No. Delete a user's call log and Delete a user's call history appear under both. `phone_call_log:write` concerns the user's own call log information, and `phone_call_log:write:admin` concerns that of all users.

**What does `phone:write:admin` allow for individual users?**
Described as viewing and managing all users' phone information, it is associated with APIs that assign a phone number to a user, update a user's calling plan and profile settings, update multiple users' properties in batch, post an SMS message, upload a fax file and delete a user's call history.

**Which scope lets a user's app download that user's recordings?**
`phone_recording:read` covers the user's own call recording information with Get user's recordings, Get recording by call ID, Download a phone recording and Download a phone recording transcript.

**What does the admin read scope for recordings add?**
For all users' recordings, `phone_recording:read:admin` adds two APIs, Get call recordings and Get meeting recordings.

**Which recording scope addresses subaccounts?**
That is `phone_recording:master`, for viewing and managing subaccounts' call recording information. Its APIs are Get user's recordings, Get call recordings, Get recording by call ID, Download a phone recording and Download a phone recording transcript.